**Q: How do I count how many thinking blocks were affected on a single Claude request?**

Count the entries in `input_transformations`, which the Claude Messages API returns for thinking-capable models under the beta header `thinking-binding-controls-2026-08-01`. An empty array (`[]`) means no `thinking` block was dropped and none failed the preserved-thinking check. Otherwise each affected block gets one entry, typed `thinking_dropped` or `thinking_mismatch_allowed`:

```json
"input_transformations": [
  {"type": "thinking_dropped", "path": "messages.7.content.0", "reason": "prefix_binding_mismatch"}
]
```

This example reports one block. Its `path` indexes the `messages` array exactly as your client sent it, so `messages.7.content.0` is `messages[7]`, content item `0`, in that request's body. Skip entries whose `type` or `reason` you don't recognize, since later checks add values.